**Q: I'm new to this. How do I give the Zoom Plugin for Claude my credentials so its MCP servers can authenticate?**

Export bearer tokens as environment variables. The MCP definitions bundled with the partner-built Zoom Plugin, found in Anthropic's `knowledge-work-plugins` repository, expect three:

```bash
export ZOOM_MCP_ACCESS_TOKEN="your_zoom_user_oauth_access_token"
export ZOOM_DOCS_MCP_ACCESS_TOKEN="your_zoom_docs_mcp_access_token"
export ZOOM_WHITEBOARD_MCP_ACCESS_TOKEN="your_zoom_user_oauth_access_token"
```

`ZOOM_MCP_ACCESS_TOKEN` is for the main Zoom MCP server, `ZOOM_DOCS_MCP_ACCESS_TOKEN` is for the Zoom Docs MCP server, and `ZOOM_WHITEBOARD_MCP_ACCESS_TOKEN` is for the Whiteboard MCP server. The placeholders show a Zoom user OAuth access token for the main and Whiteboard variables, and a Zoom Docs MCP access token for the Docs variable.